Lucía was testing an Agent Skill in Claude Code and scrolling through each response by eye, hunting for signs that the skill had been used. She wanted a yes-or-no answer that a shell script could count.

Claude Code's JSON output can be searched for a `Skill` tool call naming her skill:

```bash
SKILL_NAME="my-skill"

check_triggered() {
  local query="$1"
  claude -p "$query" --output-format json 2>/dev/null \
    | jq -e --arg skill "$SKILL_NAME" \
      'any(.messages[].content[]; .type == "tool_use" and .name == "Skill" and .input.skill == $skill)' \
      > /dev/null 2>&1
}
```

The filter looks for a content item whose type is `tool_use`, whose name is `Skill`, and whose `input.skill` equals `SKILL_NAME`. The function should return 0 when the skill was invoked and 1 otherwise. This detection is specific to Claude Code; for a different agent client, Lucía must swap the `claude` invocation and detection logic for whatever that client provides.